A release engineer looking at a demo project tracker asks what each part compiles into and how it reaches AWS. For Canopy, the JIRA-like app specified in `prompts/canopy/BUILD_PLAN.md` of Anthropic's archived repository anthropics/riv2025-long-horizon-coding-agent-demo, the plan defines three build outputs.

Running `npm run build` in `frontend/` produces the `dist/` folder. The Lambda handlers of the backend are bundled by esbuild, a step that the AWS CDK handles. Running `cdk synth` produces the CloudFormation template for the infrastructure.

Deployment goes through CI/CD. GitHub Actions runs `cdk deploy` plus an S3 sync. The repository's README advises reviewing the IAM policies, the agent's command allowlist and the test-verification gates against one's own threat model before deploying to any account holding real workloads or data.